Reviewers at a payroll-software vendor keep rejecting the Claude agent's code changes because they arrive untested. The developer wants to add one sentence to the agent's instructions without building a second agent. In Claude Managed Agents, the PHP SDK method for this is `$client->beta->agents->update()`. It takes the agent's ID as the first argument, then its version, then the fields to change:

```php
$updatedAgent = $client->beta->agents->update(
    $agent->id,
    version: $agent->version,
    system: 'You are a helpful coding agent. Always write tests.',
);
echo "New version: {$updatedAgent->version}\n";
```

Here `$agent` is the existing agent, and `system` is the only field being changed. Because an agent object is immutable per version, the changed prompt produces a new version, and its number is in the `version` property of the returned object. If the application starts sessions with an explicit agent version, `$updatedAgent->version` is the number to use for the new instructions.